`user.interrupt` acts on the execution of a Claude Managed Agents agent, not on what the agent reads. The agent stops wherever it is in the task and never sees the interrupt as a message. The event therefore cannot explain why the work was stopped or what should replace it. To give new direction, such as a different file to look at, the client sends a separate follow-up `user` event afterward, for example a `user.message` with the new instructions.